**Briefing: the Code with Claude session on building a proactive agent workflow with Claude Code**

One of the Code with Claude sessions listed on claude.com covered building a proactive agent workflow with Claude Code. Its subject was routines, and its description presented them through what they do for a developer. In the description's words, "Routines turn Claude Code into a proactive teammate that reads your repo and opens a PR before you've opened your laptop." Here "repo" is short for a code repository and "PR" for a pull request, a proposed code change submitted for review. The claim is about timing as well as output: the repository is read and the pull request is opened before the developer has sat down to work.

The session was billed as offering three things. The first was a demonstration, in which a single routine would be built end to end. The second was a general lesson meant to apply beyond that one example, covering the three kinds of decisions behind any routine, which the description named as trigger, context and steering. The third was readiness to start: attendees were told they would "leave one /schedule command away from your first," which identifies /schedule as the command for creating a first routine.

The session's page on claude.com includes a "Watch recording" link.